**Q: We're debating whether to switch models after a refusal. Finance worries that we'd pay to cache the whole conversation again, plus some add-on for the feature that avoids it. True?**

There is no add-on. Fallback credit, a beta feature of Claude Platform (beta header `fallback-credit-2026-07-01`), has no charge of its own. Its purpose is the first half of that worry: when a request is refused and you retry it on a different model, the credit keeps you from paying to cache the same conversation twice. The retry is still a billed request. Tokens that the refused request read from its cache are priced as cache reads on the fallback model instead of cache writes, and everything else is charged at the usual model prices.